**`client.user_profiles.create` and `user_profile_id`**

`client.user_profiles.create` in the Anthropic Python SDK creates a user profile, the record that stands for a customer in Linked billing (Claude Platform OAuth, beta). The returned object has an `id` such as `uprof_01HV9Z`. Your back end later sends that ID as `user_profile_id` in the pushed authorization request that starts the customer's approval at `auth.claude.com`.

```python
client = anthropic.Anthropic()

profile = client.user_profiles.create(
    name="Example Customer Inc.",
    external_user_details={"reference_id": "cust_2abc3def"},
)

print(profile.id)
```